Hana organises a members-only book club that meets by video, and the room she wants her Linux bot to enter is locked with a passphrase. She wonders whether she must edit the code to supply it.

No edit is needed. `ZoomVideoSDKBot`, the bot built by the Zoom Video SDK Linux session-join example in the partner-built Zoom plugin, takes a session password as an optional fourth argument, placed after the session name, user name and JWT token:

```bash
./ZoomVideoSDKBot "test-session" "Bot" "$JWT_TOKEN" "password123"
```

The example's `main.cpp` reads it like this and passes it on as `session_context.sessionPassword`:

```cpp
const char* sessionPassword = (argc >= 5) ? argv[4] : "";
```

If Hana leaves the fourth argument off, the password is an empty string.